A language-tutoring app uses the Claude API to write grammar explanations, and its eval gives each one a single quality mark out of ten. After a prompt change the average fell, and the developer cannot tell whether explanations became wrong, messy or long-winded.

Claude Platform's eval guidance favours atomic checks over a holistic score like this. An atomic check scores one independent property as its own metric, for example `{correct, formatted, concise}`. Separate metrics are more reproducible than one blended number, easier to calibrate, and diagnostic, since they show which property moved.

The developer replaces the single mark with those three metrics. Where an LLM judge, a model that grades outputs, does the scoring, a separate judge call per property is preferred. A drop in `concise` with `correct` unchanged would then point directly at length.